**`resource` with AD FS (Claude Desktop on 3P)**

`resource`, the access-token audience attribute of `inferenceGatewayOidc` in Claude Desktop on third-party (3P), must be one of the relying-party trust's identifiers when the identity provider is AD FS. The app sends a value with no scheme as `https://<value>`, so a plain name or GUID does not match. Add an `https://…` or `urn:…` identifier to the trust and enter that. The attribute is used only with `bearerTokenType` set to `access_token`, and its parent object is deprecated but keeps working.